**`browserExternalPageTools` managed setting**

`browserExternalPageTools` lets administrators turn off Claude's tools on external pages in the Browser pane of Claude Desktop's Code tab. With the tools disabled, users can still visit external sites, but Claude's tools can't read or act on them.

```json
{ "browserExternalPageTools": "disabled" }
```

Use it when users should keep browsing without Claude's tools. To block external sites for both users and Claude, use `disableBrowserExternalNavigation` instead. Either setting also restricts the built-in browser in Desktop's Cowork and chat.